A junk request with accented characters in its headers crashed the Python service that a landscaping franchise uses to vet Claude prompts. The traceback ends in the line that compares the received signature string with the computed one.

The service is an AI security server for Inference hooks (available only to Claude Enterprise organizations), and the fix is to compare bytes: `hmac.compare_digest` raises when given non-ASCII `str` input. The line needs a second change as well. The `webhook-signature` header can hold several space-separated values, each shaped `v1,<base64>` in the standard base64 alphabet, so it must be split, and the request is accepted if any one value matches under a constant-time comparison.

```python
return any(
    hmac.compare_digest(expected, candidate.encode())
    for candidate in signatures.split()
)
```

`signatures` is the header's text, and `expected` is the server's own signature as bytes, including the `v1,` prefix.